Tomasz builds mobile games on a laptop that often runs short of RAM. He has Claude Code start a file watcher in the background, which sits quiet for long stretches. On heavy afternoons he comes back to find it gone, though he never stopped it.

One explanation to check is a behavior that arrived in Claude Code 2.1.193 (June 25, 2026): automatic memory-pressure reaping for idle background shell commands. Reaping here means that Claude Code ends background shell commands that are idle when memory is under pressure.

The release also provided an off switch. If Tomasz needs his idle background commands left alone, he sets this environment variable before starting Claude Code:

```bash
CLAUDE_CODE_DISABLE_BG_SHELL_PRESSURE_REAP=1
```

Leaving the variable unset keeps the automatic reaping in place.